**Q: The list mixes company marketplaces with people's personal ones. How can I tell which belong to the company?**

Check the `owner` field. List Plugin Marketplaces (`GET /v1/organizations/plugin_marketplaces` in the Claude API) returns `owner` as an object identifying either the organization or the member whose personal marketplace it is. An organization-owned marketplace shows:

```json
"owner": {
  "type": "organization"
}
```

Because `owner` is an object and not a string, compare its `type` value with `"organization"`. To filter at request time, set the `owner_type` query parameter to `organization` for the organization's marketplaces or to `user` for members' personal ones. This Plugins API endpoint requires a Claude Enterprise organization. Claude Platform (Claude Console) organizations and organizations with HIPAA readiness enabled can't use it.